Tab changes can reach Claude later than expected if the result that reported them contained only an image. The Claude API's browser use tool (`browser_toolset_20260801`) neither renders nor remembers tab state from a result lacking text, and waits for a later result that combines text with a `browser_state` block. A few words such as `Screenshot captured.` remove the delay on a `screenshot` result. A reported download event has the same effect, because the generated download lines supply the text. In both cases the API then appends its `Tab Context` footer.